The stream-first pattern fixes the order of two calls against a Claude Managed Agents (beta) session. Step one opens the session's event stream, and step two sends the user message. Reversing the steps loses events, since a stream does not deliver anything that took place before it opened. In the Go SDK:

```go
stream := client.Beta.Sessions.Events.StreamEvents(ctx, session.ID, anthropic.BetaSessionEventStreamParams{})
defer stream.Close()

_, err = client.Beta.Sessions.Events.Send(ctx, session.ID, anthropic.BetaSessionEventSendParams{
    Events: []anthropic.BetaManagedAgentsEventParamsUnion{{
        OfUserMessage: &anthropic.BetaManagedAgentsUserMessageEventParams{
            Content: []anthropic.BetaManagedAgentsUserMessageEventParamsContentUnion{{
                OfText: &anthropic.BetaManagedAgentsTextBlockParam{
                    Text: "Summarize the repo README",
                },
            }},
        },
    }},
})
```